A computational biologist, Matteo, spends his week running analyses on datasets and explaining what the outputs mean. He is looking for a public measure of whether AI models can do that kind of job.

BixBench is the match among the four science benchmarks covered in AI Fluency for Scientists (beta), a Claude Academy course. A benchmark is a standard test with fixed tasks, answers decided in advance and one score. BixBench tests analyzing data. The model has to run over 50 real biology data analyses and then answer nearly 300 questions about the results.

The two steps, performing an analysis and answering questions about it, resemble Matteo's own work. He should still read a BixBench score as evidence only about what BixBench tests.